What async tools change in Claude Managed Agents is what the agent may do between making a tool call and getting its result. In a default session it may do nothing during that interval: it can't reply to the user and can't take up other work. With async tools, which are in beta on select models, the agent carries on with its task and responds to incoming messages while the call is still running.